**I've got the model name hardcoded in every summarizer function. What's a tidier way to switch between Claude models?**

Pass the model in as an argument with a default. The Claude Cookbook guide "Summarization with Claude" (August 2024) does this in Python for its sublease summarizer:

```python
def guided_sublease_summary(text, model="claude-sonnet-5-5", max_tokens=8192):
```

Inside the function, the Messages API call `client.messages.create` receives `model=model` in place of a fixed string. Calling `guided_sublease_summary(text)` uses `claude-sonnet-5-5`, and supplying another Claude model ID through `model` changes it for that call. The guide's stated reason is to make it easier to pick different models for summarization according to the task; its earlier functions had the model name written directly into the call.